**My team builds everything with Maven, and I've been asked to add Claude to one of our services. What exactly goes in the dependency block?**

The library you want is the Anthropic Java SDK, which lets Java code call the Claude API. Its Maven dependency uses the group ID `com.anthropic`, the artifact ID `anthropic-java`, and version `3.27.0`:

```xml
<dependency>
    <groupId>com.anthropic</groupId>
    <artifactId>anthropic-java</artifactId>
    <version>3.27.0</version>
</dependency>
```

Your service must run on Java 8 or later. With the dependency in place, `AnthropicOkHttpClient.fromEnv()` creates a client from system properties or environment variables such as `ANTHROPIC_API_KEY`.